A running result can be sent more than once for the same call in async tools on the Claude Messages API. The first one answers a slow tool call right away. A later one keeps `status: "running"`, reuses the call's `tool_use_id` and carries partial output while the work continues:

```json
{
  "type": "tool_result",
  "tool_use_id": "toolu_01",
  "content": "Job 12: 120 of 228 tests done so far. FAILED test_login",
  "status": "running"
}
```

Two results for one call need a response from Claude between them.